**Prompt caching: the biggest of the free wins**

Prompt caching is the Claude Platform feature for caching repeated context, and Anthropic's guide to optimizing for cost and intelligence names it the largest free win. A free win is a lever that cuts spend without touching quality. The others in that group are token hygiene, a prompt audit against the model in use, and batch processing, which takes 50% off work that can wait up to 24 hours. The guide recommends turning prompt caching on for any workload and any model.